"How Warp builds self improving agents on Claude", an on-demand webinar with Warp and Anthropic's Applied AI team, covers three connected topics: how to capture human feedback signals, how to turn those signals into skill updates, and how to expand agents from one-off helpers into systems that compound across an organization. It also addresses taking a single agent use case and turning it into a repeatable automation pattern across teams.